**Following one shell command through a self-hosted Managed Agents deployment**

Suppose an application asks an agent to run a project's test suite, on a deployment of self-hosted Claude Managed Agents. Here you host both hostable parts of the product. The service consists of the API, the agent loop, and the storage for agents, sessions, and session history. The sandboxes are containers, VMs, or other isolated workspaces in which tools execute commands and work on files.

1. **The application calls the server.** Your code reaches the server, `cma-server`, with the SDK or the `ant` CLI. Both ends sit inside your network.
2. **The server consults the model.** `cma-server` runs the agent loop. Whenever the agent needs the model, the server calls the inference provider you configured, which is the Claude API unless you set another.
3. **A worker picks up the command.** The server never executes an agent's shell or file tools. Workers poll the server for work, and one of them runs the test command in your sandbox. A worker is either an `ant beta:worker` command or an SDK worker.
4. **The history is saved.** The server keeps the agent, the session, and the session's history in its database.

Step 3 carries a risk. The agent's `bash` tool is a real shell, and the test command runs with whatever permissions and network access the worker process has. Nothing in the worker confines it, so the isolation comes from the environment around the worker. The Docker Compose stack and the `cma-sandboxes` Helm chart give each session's worker a container or pod of its own. Anyone launching a worker by hand should use a disposable container or VM with nothing in it worth protecting.